**Design note: why a session budget depends on list prices**

A session budget in Claude Managed Agents (beta) is enforced by pricing a session's consumption at public list rates and comparing the total with a cap. Consumption that has no public list price cannot be added to that total, and two platform rules follow.

The first rule applies at creation. A request for a budgeted session is refused with a 400 error, saying no list price is available for the model, when an unpriced model appears in any of these roles:

- the agent that the session runs
- an agent named in `predefined_agents` under `subagents` or `workflows`
- the advisor configured in the agent's multiagent configuration

Each of these spends from the same pool. A multiagent session has one budget for all threads and no per-thread limits; every thread is priced at the model that served it, and advisor consultations are priced at the advisor model's rates.

The second rule applies later. If a budgeted session's usage comes to include an unpriced model, its spend can no longer be measured. The session can then pause with `stop_reason` set to `budget_reached`, and an attempt to change the budget is rejected. The way forward is to remove the cap, shown here with the Python SDK:

```python
unbudgeted_session = client.beta.sessions.update(session.id, budget=None)
print(unbudgeted_session.budget)  # None
```

Removal resumes the work that the budget paused. It is also one-way for a session, so this session continues without a cap from then on.